Step 4 of the clinical-trial-protocol skill, published in Anthropic's anthropics/life-sciences repository, generates the final sections of a clinical trial protocol but leaves them unconcatenated. When it ends, the protocol text still sits in separate files produced by Steps 2, 3 and 4. The user must proceed to Step 5, which creates the final concatenated protocol at `waypoints/protocol_complete.md`.